Before proposing to stop re-uploading conversation history to the Claude API, find out whether the application has already stopped. Capture an outgoing request and read its fields, because source code alone can mislead here: certain tool runners and SDK helpers insert `thread` without the application asking. If the captured request carries that field, the application is already requesting message threads, the mechanism by which later calls in a conversation carry only what is new.